**Can I halt one job without logging into the worker box?**

*One work item in our self-hosted Claude Managed Agents environment needs to end. My habit would be to SSH in and kill the process, but is there an API for this?*

There is a stop call that targets a work item by its ID. With the Python SDK:

```python
import anthropic

client = anthropic.Anthropic()
work_id = "..."             # the work item to stop
environment_id = "env_..."  # its self-hosted environment
client.beta.environments.work.stop(work_id, environment_id=environment_id)
```

The REST form is `POST /v1/environments/{id}/work/{work_id}/stop`, and the CLI form is `ant beta:environments:work stop`. The call returns `work.state`. As a control-plane call, it authenticates with `x-api-key` rather than the environment key, uses the `managed-agents-2026-04-01` beta header, and should be made from outside the worker host.